**Why the TypeScript Agent SDK has per-platform optional dependencies**

A per-platform optional dependency is how the Claude Agent SDK for TypeScript obtains the executable it runs. That dependency supplies a native build of Claude Code, which the SDK starts as a process in place of the bundled JavaScript used before. The switch from bundled JavaScript to the native Claude Code binary was made in SDK version 0.2.113.